Finding a planning document on a SharePoint site and analyzing it takes only read access, which Claude has for SharePoint sites and OneDrive libraries once a work or school account is connected. Renaming that document, copying or moving it, updating or deleting it, or creating a new file works only if the organization has turned on Claude's ability to make changes. That ability is called write actions in the Microsoft 365 connector, and for files it covers both OneDrive and SharePoint.